**Kubernetes token in, Anthropic token out**

An AKS (Azure Kubernetes Service) pod on Entra Workload Identity starts with a token projected by Kubernetes and needs an Anthropic access token for the Claude API. On the Entra-mediated path, Microsoft Entra sits between the two. Entra's token endpoint accepts the projected token, read from the file named by `AZURE_FEDERATED_TOKEN_FILE`, as a federated assertion under the `client_credentials` grant. Anthropic's `POST /v1/oauth/token` then accepts the access token that Entra issued. This sequence is the two-hop exchange.